To cut the exposure of secrets in Claude Code's plaintext transcripts, you can block the read and you can shorten the retention. Blocking is done with permission rules that deny reads of credential files. Shortening is done by giving `cleanupPeriodDays` a lower value, so Claude Code holds transcripts for less time. Sessions from Claude Desktop's Code tab are by default kept at any age, and the setting that gives them a limit, subject to its version requirement, is `desktopSessionCleanupPeriodDays`.